An overall confidence level, the most reliable sources found and any questionable sources worth noting all appear in a summary of the research-agent demo's notes. Claude gathers these three items in the Source Quality Assessment, the sixth requirement of the `/summarize` slash command that ships with the demo in Anthropic's anthropics/claude-agent-sdk-demos repository.